**`anthropic.WaitTool20261101Param` in the Claude Go SDK**

`anthropic.WaitTool20261101Param` describes the wait tool that async tools on the Messages API require. A pointer to it fills the `OfWaitTool20261101` variant of a `tools` entry, and its `MaxWaitSeconds` value is wrapped in `anthropic.Int`. To answer a slow call early, set `Status: anthropic.ToolResultBlockParamStatusRunning` on an `anthropic.ToolResultBlockParam` and send the final result later.

```go
anthropic.NewClient(option.WithMaxRetries(10))

// entry in tools
{OfWaitTool20261101: &anthropic.WaitTool20261101Param{MaxWaitSeconds: anthropic.Int(600)}}
```

The first line creates a client with 10 retries.